**Q: Surely Terraform is the proper way to manage Claude Managed Agents resources? I was about to introduce it to our repo just for this.**

**A:** Hold off on adding it. For a project where Terraform isn't already in use, the recommended way to manage Claude Managed Agents resources is `ant apply`, a command in the Anthropic CLI (`ant`). The recommendation depends on that condition: it covers projects with no Terraform today, which describes yours. Anthropic does publish an official Terraform provider, `anthropics/anthropic`, but that provider is in beta and breaking changes are expected. If Managed Agents resources are your only reason to adopt Terraform, use `ant apply` instead.